**Q: Full list of advisor tool error codes on the Claude Messages API beta?**

There are seven: `max_uses_exceeded`, `prompt_too_long`, `too_many_requests`, `overloaded`, `unavailable`, `execution_time_exceeded` and `model_not_found`. You find the value in `error_code` on an `advisor_tool_result_error` object, which appears as the `content` of an `advisor_tool_result` block in the response to `POST /v1/messages`.

```json
{"type": "advisor_tool_result_error", "error_code": "prompt_too_long"}
```

Keep this set separate from the web search tool's codes. The two share `max_uses_exceeded`, `too_many_requests` and `unavailable`, but `prompt_too_long`, `overloaded`, `execution_time_exceeded` and `model_not_found` are not among the codes of a `web_search_tool_result_error`.